**Q: I listed our documentation links in the system prompt, assuming that makes them available to Claude's web fetch tool. Why won't they fetch?**

The system prompt isn't an allowed URL source for the Claude API's web fetch tool. A link that appears only there can't be fetched. You can leave it in the system prompt, but repeat it in a user message:

```json
{
  "role": "user",
  "content": "Summarize https://example.com/article"
}
```

Other places that don't qualify are the model's own output and the results of other server-side tools, such as code execution, the MCP connector or tool search. The sources that count are user messages, client-side tool results, and earlier web search or web fetch results. A URL seen in none of them fails the tool's URL validation.